**Pull request description: retain recent turns when the chat loop compacts**

**What changes.** Our Python service uses on-demand compaction on the Claude API (beta `compact-2026-09-04`) with `claude-opus-5-6`. Until now it summarized the entire history. This patch switches to keep-tail compaction, so the last `KEEP_TURNS` turns stay word for word.

```python
conversation_tokens = response.usage.input_tokens + response.usage.output_tokens
if conversation_tokens > COMPACT_AT_TOKENS and KEEP_TURNS < turn < len(QUESTIONS):
    split = -2 * KEEP_TURNS
    older, recent = history[:split], history[split:]
    summary = client.beta.messages.create(
        model="claude-opus-5-6",
        max_tokens=16000,
        system=SYSTEM,
        betas=["compact-2026-09-04"],
        messages=older,
        compaction={"type": "summarize"},
    )
    if summary.stop_reason == "compaction":
        history = [{"role": "assistant", "content": summary.content}, *recent]
```

`response` is the reply just appended to `history`, `turn` counts from 1, and `QUESTIONS` is the list of user prompts that the loop walks through.

**Where reviewers should look.** Keep-tail compaction alters two parts of the loop:

- *Input to the compaction call.* It was `history` and is now `older`.
- *What comes after the block.* The returned message used to be the whole new history. Now `*recent` is placed behind it.

**What stays as it was.** The history is still replaced only when `stop_reason` is `"compaction"`. Requests after the swap are built as before, and the rules for continuing from a summary are unaffected.

**The trigger.** Output tokens are added to input tokens because the latest reply is sent again with the next request. `COMPACT_AT_TOKENS` should sit close to our real input budget. The added condition `KEEP_TURNS < turn` ensures that the conversation is longer than the tail, which prevents `older` from being empty.